**Worked example: spot-checking named deals with the Common Room roi-attribution skill**

A sales manager gives Claude three Salesforce opportunity names, one of them "Expansion", and asks whether Common Room reached those deals first. The roi-attribution skill in the partner-built Common Room plugin routes this request to path B, the outcome-first spot check for 10 or fewer named opportunities.

Names such as "Renewal" and "Expansion" repeat, so Claude first counts the opportunities carrying each name. If "Expansion" matches more than one, Claude either adds an Account group with the company's domain to the filter or asks the manager which deal is meant.

Finding the contacts on each deal works even without action logs. Claude calls `list_objects` for Contact with a filter in two layers. The outer group has `target: "Object"` and the `cot_` object type id of Opportunity Contact Role, the junction linking contacts to deals. Inside it sits a group for the Opportunity `cot_` holding `stringFilter` `objectName` `eq <opp name>`. The junction has to be written out, because a filter that skips it returns nothing. Three deals need an `or` group of these filters, as `stringListFilter` on `objectName` errors.

Claude then tests `list_action_logs`, the per-contact workflow history, on one contact. A reply of "Contact actions are not enabled" ends path B there. If the test works, Claude queries each `contactId` with `since` set to the created date minus the lookback, following `nextCursor` until `hasMore` is false. The sourced candidate is the earliest `succeeded` log before creation whose action matches the `sourced_actions` agreed with the manager, and other workflow steps are ignored. This costs about 2 calls per contact, and the logs cover workflow sends and segment changes but not research.